**`code-quality` example plugin, `validate-commit.sh`: which linters, and how are problems counted?**

ESLint handles `.js` and `.ts` files through `npx eslint "$file" --quiet`, and Pylint handles `.py` files through `python -m pylint "$file" --errors-only`. This hook script, from the standard example in Anthropic's plugin-dev plugin-structure skill, picks the linter with a `case` statement inside a loop over the changed files. The `ISSUES` counter rises by one per file whose linter fails, so it counts failing files, not individual lint messages.

```bash
ISSUES=0

for file in $CHANGED_FILES; do
  case "$file" in
    *.js|*.ts)
      if ! npx eslint "$file" --quiet; then
        ISSUES=$((ISSUES + 1))
      fi
      ;;
    *.py)
      if ! python -m pylint "$file" --errors-only; then
        ISSUES=$((ISSUES + 1))
      fi
      ;;
  esac
done
```